**My `ant apply` job has `environment: agents-prod` and runs on `main`. I assumed the federation rule should match the branch name and cover all our workspaces. Correct?**

Neither assumption fits. A federation rule is the Workload Identity Federation setting that a GitHub Actions job names to exchange its identity token for Claude API access. Because your job names an environment, the token's `sub` claim is built from that environment:

```text
repo:<owner>/<repo>:environment:agents-prod
```

Set the rule's `subject_prefix` to match that value, with your owner and repository filled in.

For scope, enable the rule for a single workspace, the one recorded in `claude-lock.json`. With only one workspace enabled, the token exchange doesn't need a workspace ID, and it's the only workspace whose credentials `ant apply` accepts for that lockfile anyway.